**Setup token pasted into a team chat by accident. Full compromise procedure?** MCP tunnel on Claude Enterprise. Nothing else was posted.

If the setup token is the only thing that could be exposed, follow the response for a token leak. The same goes for a connect token exposed alone: one kind of token means the leak response. The response for a compromise applies to three other cases: both tokens, a private key (your certificate authority's or your server certificate's), or an Owner's account. Make sure the connect token couldn't be exposed as well, since the two tokens together let an attacker run a proxy that Anthropic trusts and read your requests.